**Questions about CLAUDE.md files and the claude-md-improver skill**

*What does the skill do?* Published in the CLAUDE.md Management plugin (`plugins/claude-md-management`) of the anthropics/claude-plugins-official repository on GitHub, claude-md-improver exists to give Claude Code optimal project context. It scans a codebase for all CLAUDE.md files, evaluates their quality against templates, outputs a quality report and afterward makes targeted updates.

*Where are those templates?* The skill keeps its CLAUDE.md templates in `references/templates.md`, arranged by project type.

*Which file is shared with a team, and which is private?* In the skill's classification, the project root file `./CLAUDE.md` is the primary project context and is checked into git for the team. The local overrides file `./.claude.local.md` holds personal or local settings, is gitignored and is not shared.

*Is there a file that spans projects?* The global defaults file `~/.claude/CLAUDE.md` carries user-wide defaults across all projects.

*What about monorepos and nested folders?* Package-specific files at `./packages/*/CLAUDE.md` give module-level context in monorepos, and a subdirectory file in any nested location gives context for a feature or domain. The skill states that Claude auto-discovers CLAUDE.md files in parent directories, so monorepo setups work automatically.

*What does the skill keep out of these files?* It tells Claude to keep updates minimal. Four things are to be avoided: restatements of what the code already makes obvious, generic best practices that are already covered, one-off fixes that are unlikely to recur, and verbose explanations in places where a single line would do.